**I just found the file creation toggle in Claude. What do people typically use it for?**

Three workflows are common with code execution and file creation. You can build a financial model in Excel with working formulas, formatting and charts. You can turn CSV data into a formatted Word or PDF report with charts and insights. You can also upload a PDF containing tables or forms and have Claude extract the data into a spreadsheet, with a prompt like this:

```
Extract all the data from this PDF into an Excel spreadsheet and create a 
summary chart.
```

Claude pulls the data, organizes it in spreadsheet format and adds visualizations.